**Q: Checking an assumption: if I archive a memory store, it drops out of what `anthropic_beta_bedrock_memory_stores` returns unless I ask for it. Is that right?**

Yes. This data source, part of the Anthropic Terraform provider, lists memory stores and leaves archived ones out of its results by default. The control is `include_archived`, an optional Boolean argument that defaults to false. Set it to true and archived stores are included:

```hcl
data "anthropic_beta_bedrock_memory_stores" "with_archived" {
  include_archived = true
}
```

To tell the two kinds apart in the `items` list, read each item's `archived_at` attribute. It holds the time the store was archived and is null for a store that hasn't been.